A developer who searches a Claude Managed Agents (beta) session for the reasoning behind an advisor model's guidance will not find it. With a plaintext advisor, the client can read the advice that was delivered to the primary thread. With a redacted advisor, the client sees a `redacted` placeholder in its place. Choosing one kind over the other changes only whether the advice is visible, because the advisor's thinking stays hidden in both cases.